**Prompt cache invalidation with thinking**

Prompt cache invalidation, the event in which cached prompt content can no longer be reused, is subject to defined rules on the Claude API when thinking is in use. Prompt caching and thinking are consequently not independent features on Claude Platform. An application that combines them should be designed around the rules that state what invalidates the cache under thinking, and should not assume that caching works exactly as it did before thinking was introduced.